**Linking an AI assistant to the system that holds employment records**

Priya manages operations at a small design studio whose staff are employed through Remote, a global employment company. She uses Claude for drafting and analysis and wonders whether it can be attached to the place where her team's employment details live.

The Claude marketplace on claude.com has a listing for the Remote connector. Its description reads: "Connect any AI to your Remote employment infrastructure." That matches Priya's situation, since her studio's employment already runs on Remote and the connector exists to link an AI tool to it. The listing, at claude.com/marketplace/plugins/remote-com-connector, carries an "Add to Claude" option, which opens in a new tab. Priya goes to that page and selects "Add to Claude" to begin adding the Remote connector.